**I thought Claude's automatic caching picks the best place to cache. My prompt is a static system prefix plus a final block with a timestamp and the user message. Won't a top-level `cache_control` sort that out?**

No. Automatic caching, enabled by one `cache_control` field at the top level of the request, puts the breakpoint on the last cacheable block. In your layout that's the block that changes every request, so the prefix hash never repeats and you get no hits.

Use an explicit breakpoint on the last static block instead:

```json
"system": [
  {
    "type": "text",
    "text": "You are a helpful assistant.",
    "cache_control": { "type": "ephemeral" }
  }
]
```

Automatic caching is best suited to multi-turn conversations with a growing message history.